# How to exchange a Sign in with Claude code for an ID token in Python

In Sign in with Claude (beta), an approved sign-in returns a `code` to your redirect URI. After checking the callback's `state`, `iss` and `error`, your back end trades that code for an ID token, a JSON Web Token (JWT) about the user that Anthropic signs. Make the trade immediately: the code works once and expires after 5 minutes.

No SDK covers `auth.claude.com`, so this example uses `httpx`. The code verifier is the PKCE (Proof Key for Code Exchange) value that you stored when the sign-in began. The client assertion is a short-lived JWT from your identity provider, read on each call because its file rotates.

```python
import os
from pathlib import Path

import httpx

CLIENT_ID = "clid_01ABcDeFgHiJkLmNoPqRsTuV"
REDIRECT_URI = "https://app.example.com/claude/callback"


def exchange(code: str, code_verifier: str) -> str:
    assertion = Path(os.environ["CLIENT_ASSERTION_FILE"]).read_text().strip()
    response = httpx.post(
        "https://auth.claude.com/v1/oauth/token",
        json={
            "grant_type": "authorization_code",
            "code": code,
            "code_verifier": code_verifier,
            "redirect_uri": REDIRECT_URI,
            "client_id": CLIENT_ID,
            "client_assertion_type": "urn:ietf:params:oauth:client-assertion-type:jwt-bearer",
            "client_assertion": assertion,
        },
    )
    response.raise_for_status()
    return response.json()["id_token"]
```

A public client omits both assertion fields, and an app with a client secret sends `client_secret` instead of them.

The response looks like this:

```json
{
  "access_token": "EXAMPLE_ACCESS_TOKEN",
  "token_type": "Bearer",
  "expires_in": 3600,
  "id_token": "EXAMPLE_ID_TOKEN",
  "scope": "openid email"
}
```

Only `id_token` matters for sign-in, and `access_token` isn't needed. Your back end receives the ID token directly, so the browser never carries it. Validate it before reading any claim.

If your app relies on an authentication library, take care before substituting this request for the library's own token request, because the library might then skip security checks.